**Q: I'd like my Cowork plugin to react automatically at certain moments, say before a tool runs. What moments can I attach to, and where is that configured?**

Those reactions are hooks. The create-cowork-plugin component schemas in Anthropic's anthropics/knowledge-work-plugins repository define them in JSON at `hooks/hooks.json` and list nine events. `PreToolUse` fires before a tool call executes, which is your case, and `PostToolUse` fires after a tool call completes. `Stop` fires when Claude finishes a response, and `SubagentStop` when a subagent finishes. `SessionStart` and `SessionEnd` fire when a session begins and ends. `UserPromptSubmit` fires when the user sends a message, `PreCompact` fires before context compaction, and `Notification` fires when a notification fires.